**Q: My understanding is that if `startMeeting` fails in Zoom's React Native Meeting SDK and my ZAK token hasn't expired, the token is off the suspect list. Is that right?**

No, expiry is only part of it. The Zoom plugin in Anthropic's knowledge-work-plugins repository has a React Native Meeting SDK troubleshooting guide, and it gives two checks for a failing `startMeeting`. The first is the one you have in mind: verify that `zoomAccessToken`, the value also called the ZAK, is present and unexpired. The second check concerns whose meeting it is. In the guide's words: "Ensure host account and meeting ownership match ZAK context." A ZAK that is still within its lifetime therefore doesn't end the investigation. You also need to compare the host account and the meeting's owner against the context of that ZAK.